**I'm building the operator experience for the Claude for commerce merchant agent on the Claude Agent SDK. Where does the human sign-off happen? Can I just look for a "yes" in the conversation?**

Don't parse the chat. In Claude for commerce, Anthropic's open-source commerce blueprint, an approval typed into the conversation approves nothing. The merchant agent's writes are staged changes, meaning proposals that wait until a person approves them outside the conversation. On your Agent SDK path, that approval is a confirmation prompt in the console.

The other two runtimes use their own mechanisms. The Messages API version puts a button in the merchant portal, and the Claude Managed Agents version sets an always-ask permission policy on the apply tool. Until a person uses the mechanism for that runtime, the change remains unapplied.